**Reference card: Claude Admin API endpoints by cloud platform**

On Claude Platform on AWS and on Claude Models on Google Cloud (Anthropic managed), part of the Admin API is callable. On both, you authenticate with the cloud platform's own credentials in place of the usual Admin API credentials, and you send requests to the platform's base URL. Google Cloud uses the organization-level base URL.

| Endpoints | AWS | Google Cloud |
| --- | --- | --- |
| `/v1/organizations/workspaces` | create, get, list, update, archive | create, get, list, update, archive |
| `/v1/organizations/external_keys` | register, get, list, update, delete | create, get, list, update, delete |
| `/v1/organizations/analytics/usage` and `/v1/organizations/analytics/cost` (beta) | available | available |
| `/v1/organizations/usage_report/messages` (legacy) | not listed | available |
| `/v1/organizations/compliance_settings` | get, update | not listed |
| `GET /v1/organizations/rate_limits` | not listed | available |
| `GET /v1/organizations/workspaces/{workspace_id}/rate_limits` | not listed | available |
| Telemetry destinations | available | available |

**Reading the rows.**

External keys are customer-managed encryption keys (CMEK). AWS validates a key at the moment you attach it to a workspace. On Google Cloud, you verify and attach a key by following the CMEK setup for Google Cloud KMS.

The two `analytics` paths belong to the Usage and Cost Analytics API, which is in beta. The `usage_report` path is the usage endpoint of the legacy Usage and Cost API.

Compliance settings read and change the Compliance API setting.

On Google Cloud, the Rate Limits API endpoints listed are the two that read limits, and telemetry destinations send OpenTelemetry traces to your observability platform.

The AWS column is a closed list, so member, invite, API key and rate limit endpoints are unavailable there.